**Q: I page through uploaded files in Ruby with `after_id:` and `has_more` on `client.beta.files.list`. What do I need to change when upgrading?**

Manual pagination changed in Anthropic Ruby SDK 1.67.0 (2026-08-27). Earlier, `client.beta.files.list` returned an `Anthropic::Internal::Page` with `data`, `has_more`, `first_id` and `last_id`, and took `before_id:` / `after_id:`. It now returns an `Anthropic::Internal::PageCursor`, which exposes `data` and `next_page_`, and it paginates with `page:` / `ids:`.

```ruby
result = client.beta.files.list  # Anthropic::Internal::PageCursor
result.data
result.next_page_
```

Loops built on `has_more`, `first_id`, `last_id`, `before_id:` or `after_id:` need rewriting around the new names. Code that iterates with `auto_paging_each` needs no edits, because that method was left unchanged.